**Commit message: fix three gaps in the Claude workspace limits report**

```text
limits-report: cover default workspace, inherited values, null models
```

The weekly report reads Claude Platform's Rate Limits API through the Python SDK, using an Admin API key from `ANTHROPIC_API_KEY`. This commit changes three things.

*Workspace IDs.* The ID collector calls the Admin API's List Workspaces endpoint, and the report never had a row for the default workspace. That endpoint leaves the default workspace out unless the request passes `include_default=true`, which it now does. To spot-check IDs by hand, open Workspaces in the Claude Console at `platform.claude.com/settings/workspaces`.

*Inherited values.* The column titled "limits in effect" was filled from the default response of `/v1/organizations/workspaces/{workspace_id}/rate_limits`, which covers overrides and nothing else. The call now sets `include_inherited=True`, so values coming from the organization appear too, each tagged with its source.

*Null models.* The formatter joined `entry.models` unconditionally, but groups that aren't model groups, such as batch, have `models` set to `null`. The label is now built conditionally, and both reads share the formatter.

```python
import anthropic

client = anthropic.Anthropic()

def label(entry):
    models = f" ({', '.join(entry.models)})" if entry.models else ""
    return f"{entry.group.type}{models}"

for entry in client.organization.rate_limits.list():
    print(label(entry))
    for limit in entry.limits:
        print(f"  {limit.type}: {limit.value}")

for entry in client.organization.workspaces.rate_limits.list(
    "wrkspc_01JwQvzr7rXLA5AGx3HKfFUJ",
    include_inherited=True,
):
    print(label(entry))
    for limit in entry.limits:
        print(f"  {limit.type}: {limit.value} ({limit.source.type})")
```

No paging logic was added. The first call returns organization-level limits, the second returns one workspace's, and looping over either result pulls additional pages as they are needed.